**Q: I run an inside sales group, so I want both sides. How did Anthropic's buying agent change things for Enterprise buyers and for the reps?**

Carl Johnson, a sales development leader at Anthropic, addressed both on September 30, 2026. Among buyers, many of Anthropic's new self-serve Enterprise customers talked to the buying agent, a Claude-powered chat agent, before they bought. The team found that those who did had a better understanding of what they were buying. For reps, the agent changed how the day was spent. Johnson said the team could focus most of its time and energy on educating customers earlier in their buying journey, holding more live customer conversations and spending time in person at events.